**`/mcp` and server tool counts**

`/mcp` is the Claude Code slash command that shows MCP (Model Context Protocol) servers. In Claude Code 2.1.128, released on May 4, 2026, it began displaying the tool count for each connected server. The same change made it flag any server that connected with 0 tools.

```
/mcp
```